**What gets attached to a session, and what gets stored inside it**

Attaching secrets to a session and addressing one secret happen at different levels in the Claude Managed Agents beta. A session is handed the whole container by way of `vault_ids`. One individual secret, such as a static bearer token for MCP, is reached through a longer URL that first identifies the container and then the item:

```
/v1/vaults/{vault_id}/credentials/{credential_id}
```

The outer level, rooted at `/v1/vaults`, is the vault. The inner level is the credential.